Product Pricing for Etsy is a plugin listed in the Claude marketplace and aimed at people who sell on Etsy. According to its listing, it helps with pricing Etsy products in three ways. It shows every Etsy fee that applies in the seller's country, it shows what is left for the seller once those fees are taken, and it gives the price the seller needs in order to make the profit they want.